A Claude Desktop SSH session that starts despite `sshHostSandboxUnavailable` being `refuse` may be running under managed values that loosen the sandbox, for example `sandbox.failIfUnavailable` or `sandbox.enabled` set to `false`. Such values can sit in the host's Claude Code managed settings, the server-managed settings, or a gateway's `code` settings, and they outrank the values in the Claude Desktop policy. That priority holds even where `parentSettingsBehavior` is `"merge"`.